**Q: `events/poll` with MCP Inspector: how are `--event-arg` values typed, and why would a poll exit 1?**

With `--method events/poll` in the MCP Inspector CLI, each `--event-arg key=value` is JSON-parsed when the value parses as JSON and sent as text when it doesn't. `region=us-west1` isn't valid JSON, so it goes out as text, while `count=1` is parsed.

Three problems with the event type are usage errors that exit `1`: the name passed to `--event-name` is unknown, the type is excluded (`events/list` shows those under `excluded`, for invalid `x-mcp-header` annotations), or the type doesn't offer poll delivery. Exit `1` with code `events_unsupported` is a different problem: the server doesn't advertise the Events extension, or the connection is legacy, and Events needs the 2026-07-28 protocol or later.